Which Settings text accompanies a chat message in Outlook depends on where it came from. Writing style text that the user typed or approved always goes along. A guide generated from sent mail goes only when the current user is the one who agreed to its creation or use. A brief writing-style note between two marker lines, written by add-in versions from April 13 to 17, 2026, is omitted. That note sits in the Instructions field, which Claude for Outlook, part of Claude for M365, sends with each chat request.